Subagent delegation is the practice of handing parts of a task to helper agents that work in parallel. Claude Fable 5 launches these parallel subagents more readily than prior models did. For a harness, the code and prompts that surround the model, this leads to two recommendations: use subagents frequently, and give the model explicit guidance in the prompt about when delegation is appropriate.